Having the Google bearer token fetched and kept fresh automatically, with nothing about authentication in the constructor, is possible when calling Claude Models on Google Cloud (Anthropic managed) from TypeScript with `AnthropicGoogleCloud` (package `@anthropic-ai/google-cloud-sdk`). What makes it work is Application Default Credentials, and one way to set them up is this command:

```bash
gcloud auth application-default login
```